# How to run the `ant` CLI through a proxy or gateway

A proxy or gateway between the `ant` command-line tool and the Claude API may require headers of its own. The `ANTHROPIC_CUSTOM_HEADERS` environment variable supplies them, and it needs the latest version of `ant`.

**1. List the headers.** Use the form `Name: value`, one header per line.

```bash
ANTHROPIC_CUSTOM_HEADERS="X-Team: docs
X-Environment: staging" ant models list
```

This form sets the variable for one command. If you export it instead, other programs in that terminal that read it send the headers as well, Claude Code and programs that use the SDK among them.

**2. Move the key if the gateway asks for it.** `ant` puts the API key in the `Authorization` header. For a gateway that wants `X-Api-Key`, add that line to the custom headers and unset both credential variables, which keeps the CLI from also sending `Authorization`. Here `GATEWAY_URL` is your own shell variable, and `<key>` stands for your key.

```bash
unset ANTHROPIC_API_KEY ANTHROPIC_AUTH_TOKEN
ANTHROPIC_CUSTOM_HEADERS="X-Api-Key: <key>" ant --base-url "$GATEWAY_URL" models list
```

**3. Account for profiles.** `--profile` selects a named profile for a command. With it, requests ignore `ANTHROPIC_BASE_URL`, along with any `Authorization` or `X-Api-Key` line in `ANTHROPIC_CUSTOM_HEADERS`, unless you pipe a key or token to the command. Name the gateway with `--base-url` or with the profile's `base_url`.

**4. Verify.** Add `--debug` to see the headers that the command sends.